**How big can a plugin upload be?**

*Max size for a plugin upload? I assumed the 32 MB figure from marketplace validation applies, and that going over gives a 400.*

The 32 MB cap belongs to `validate_archive`, which checks a zipped marketplace. Creating a plugin or a version through the Claude Enterprise Plugins API has its own limits. The request body can be up to 200 MB, the uncompressed files can total up to 200 MB, and the upload can hold up to 5,000 files. Anthropic can raise the file count.

An oversized request body doesn't produce `400`. It returns `413` with the error type `request_too_large`, so handle that status separately. The body and uncompressed limits are distinct, which means a compact archive can fit the first and still exceed the second.